A freelance contractor has been handed a client's repository the day before a release. She would like advice on making Claude Code more useful there, but she doesn't want a tool adding configuration or editing anything while the branch is about to ship.

Claude Code Setup, a plugin in the Claude marketplace on claude.com, suits this because it operates in read-only mode. It examines the codebase and gives recommendations for Claude Code automations without modifying the user's files. She can ask "recommend automations for this project", read the suggestions for hooks, skills, MCP servers, subagents and slash commands, and find the repository as she left it. The plugin's output is advice, so acting on any recommendation is a separate step that she can take after the release.